Reading a new protocol draft, a patient recruitment manager worries that the entry rules are so tight that sites will struggle to enroll anyone. She wants to see how her team's rules stack up against comparable studies.

If the draft came from Claude with the Clinical Trials connector added, a follow-up prompt handles this. Claude can read each trial's full criteria on ClinicalTrials.gov, so she sends:

```
Compare our eligibility criteria with those of the similar trials you found. Show where ours are stricter, and cite each trial's NCT number.
```

The prompt builds on the similar trials that Claude already located during the protocol work. Asking where the team's criteria are stricter focuses the comparison on her concern, and the cited NCT numbers give her a reference for each trial in the comparison.